Checking how a plugin marketplace's latest synchronization went means looking for `success`, `in_progress`, or one of four failures: `failed_content`, `failed_transient`, `failed_auth` or `failed_limits`. A null shows that no synchronization has been attempted, which is permanently the case for upload-based `manual` marketplaces. The Claude Enterprise Plugins API puts this outcome in the `sync_status` field returned by `GET /v1/organizations/plugin_marketplaces`, and may also return an unnamed value as stored.